**Where subscriber API credits can be spent on Claude Platform**

Two boundaries define the monthly API credits that accompany Claude Max, Ultra, and Team plans: the platform that serves a request, and the product that makes it.

The platform boundary is strict. The credits are usable only on Claude Platform, for the Claude API. No cloud platform accepts them, and using the Claude Console together with a cloud platform does not create an exception.

The product boundary admits four products: the Claude API, Claude Managed Agents, the Claude Agent SDK, and the playground in the Claude Console. It excludes Claude Code and extra usage in the Claude apps. A developer could therefore test a prompt in the playground, build an agent with the Claude Agent SDK, and call the Claude API from an application, all on included credits. A Claude Code session by the same developer would not be covered.

Inside these boundaries, little setup stands between a subscription and a running application. The subscriber links a Claude Console organization to the plan, and credits begin arriving in that organization. Adding a payment method to Claude Platform is not required.

The organization matters at request time as well, because requests intended to draw on the credits are made in the linked organization. To confirm that a balance exists there, open the Console Billing page at `platform.claude.com/spending/billing` and read the **Promotional credits** section, which lists the amount and the expiry date.